Someone who wants Claude to work with the Radix Underwriting MCP (Model Context Protocol) server can get both a connection to that server and skills written for it in a single package. The skills act on Radix deals, and the server connection ships together with them. That package appears in the Claude marketplace as the Radix Underwriting plugin.